**Q: My app sends several messages into one TypeScript Agent SDK session, and I lose track of which result answers which message. How do I match them up?**

Two fields on `SDKResultMessage`, the final message with `type: "result"`, point back to the `uuid` values on the messages that you sent. `user_message_uuid` is a single string, the `uuid` of the message that this turn answered. `user_message_uuids` is an array of strings that lists the `uuid` of every message of yours that Claude Code answered in this turn.

Either field can appear on the success arm (`subtype: "success"`) or on the error arm, so you can read them without narrowing on `subtype`. Both are optional, which means your code must handle results that lack them:

```typescript
if (message.type === "result") {
  console.log(message.user_message_uuid);
  for (const id of message.user_message_uuids ?? []) {
    console.log("answered:", id);
  }
}
```